**New here. What's the difference between `invalid_request` and `invalid_scope` when calling the Claude OAuth PAR or token endpoint?**

In Claude Platform OAuth (beta), `invalid_request` from the pushed authorization request (PAR) or token endpoint means a required parameter is missing or invalid. Examples are leaving out `state`, leaving out the PKCE challenge, and sending a `user_profile_id` that isn't an active user profile in your organization.

`invalid_scope` is about scopes. You get it when you request a scope that isn't allowed for your app, or when a refresh of a billing connection includes a `scope` parameter, which such a refresh must not send. It also appears when `billing:attribution` was removed from your app, and in that case a code exchange uses up the code.